Mei, a pastry chef, has a solid travel plan from Claude, but it is all text. She recognizes places by sight better than by name, so she has been searching for each stop separately to see what it looks like. Claude can add photos to the itinerary when asked. The instruction is short: "Include small thumbnail images at key locations with links to photo galleries." Thumbnails are small preview pictures, and each gallery link lets her browse a full set of images for that place. She can name a size if she wants one, such as 160x120px. The request fits in the first prompt for an itinerary, or she can return to her chat with Claude and ask for it as a change to the existing document.